Three quantities can be counted to keep a Claude API task from running on: seconds, calls and tokens. Each has an enforced limit that the model can't see (a stop) and an unenforced count that it can see (a signal). For seconds, a task timeout goes with the elapsed time shown to the model. For calls, a cap per task goes with a last-call message. For tokens, `max_tokens` on one response goes with a task budget across the loop.